Tomasz switched one line in his Rust service from `client.messages()` to `client.beta().messages()`, and a helper that expects a `Message` no longer fits the result. He suspects he is now calling a different URL.

He is not. In the Anthropic Rust SDK, the beta models, messages and message batches resources under `client.beta()` call the same endpoint paths as `client.models()`, `client.messages()` and `client.messages().batches()`, and their params types carry the same names, such as `MessageCreateParams`, `ModelListParams` and `BatchCreateParams`. The return types are what change: each gains a `Beta` prefix. Both `create` methods send `POST /v1/messages`, but the beta one returns `BetaMessage` rather than `Message`. In the same way, `ModelInfo` becomes `BetaModelInfo` and `MessageBatch` becomes `BetaMessageBatch`. Tomasz fixes the problem by changing his helper to accept `BetaMessage`.